**Q: To remove the tool policies from my in-process MCP server, I called `setMcpServers()` (TypeScript Agent SDK) with the `tools` key left out. Why are the policies still active?**

Omitting the key means "keep what is there". For an in-process server, `tools` is the list of per-tool permission policies (Agent SDK v0.3.301 or later), and `setMcpServers()` handles it in three ways. A list with entries replaces the current policies, an empty list clears every policy on the server, and a config with no `tools` key leaves them in place. To clear them, spread `records`, the config that `createSdkMcpServer()` returned, with an empty list:

```typescript
{ ...records, tools: [] }
```

Include your other in-process servers and any server an earlier `setMcpServers()` call added, or the call disconnects them.